Dana runs a six-person landscaping company and starts most mornings with five browser tabs open: the bank, the invoicing tool, the inbox, the calendar and the sales tracker. By the time she has read them all, she still isn't sure what matters most.

The business-pulse skill is built for that problem. It belongs to Anthropic's small-business plugin, kept in the GitHub repository anthropics/knowledge-work-plugins, and it produces a one-page cross-functional snapshot for owners of small and medium businesses. The skill has Claude pull live data from every connected tool, synthesize it into a single scannable brief, and surface the single most important thing to act on today. Its own summary is "One prompt, one page." Dana asks once and gets one page, with one priority called out.